For a seminar paper on how prices form, an economics student called Inès wants to look at standing buy and sell offers, recent trades and price movement over time. She would like to do the exploring in conversation with Claude.

The Revolut X plugin in the Claude marketplace, made by Revolut LTD., lets users analyze markets on Revolut X through natural language. Six of its tools, the named functions it adds to Claude, deal with market data:

```
get_currencies
get_currency_pairs
get_order_book
get_tickers
get_candles
get_public_trades
```

In trading vocabulary, an order book is the list of standing buy and sell offers, so `get_order_book` matches her first interest and `get_public_trades` her second. Candles summarize price movement per time interval, which points her to `get_candles`. The remaining three, `get_currencies`, `get_currency_pairs` and `get_tickers`, are named for currencies, currency pairs and tickers.